**Where a refusal shows up in a Claude Code policy mod test**

An error naming two mods, the one that was stopped and the one that stopped it, is how a refusal appears when you test a Claude Code policy mod, meaning a mod an organization lists in `prependPlugins`. It is thrown at the moment the mods load. In the `claude-code/testing` kit for TypeScript, all mods load together when the test body first calls something on `$`, so the line to watch is the first one of that kind, such as:

```typescript
await $.tool.call({ tool: 'Bash', command: 'ls' })
```